generate-design is the tool in the Canva connector for Claude that generates new Canva designs. It is listed alongside get-design-generation-job, and the two are the final entries in the connector's list of 17 tools. The connector's listing in the Claude marketplace on claude.com says that users can generate new Canva designs directly from Claude.